**GoMarble for Claude only connects to ad platforms, right? No store or analytics data?**

No, it reaches further than ad platforms. The Claude marketplace listing for the GoMarble plugin names five ad platforms (Meta, Google, TikTok, LinkedIn and Microsoft Ads) and says they can be connected with four other services: GA4, Shopify, Klaviyo and Search Console. The stated purpose of connecting them is that the user can then "ask what changed and why." A marketer who runs TikTok ads for a Shopify store, for example, could connect both through GoMarble and put that question to Claude.